The team behind a customer support assistant routes each turn of a chat to one of several Claude models. To tidy up, a developer plans to strip Claude Sonnet 5.6's reasoning out of the stored chat whenever a turn goes to another model.

That cleanup isn't needed, and it loses something useful. Thinking blocks, the parts of a response that hold the model's reasoning, carry over from Claude Sonnet 5.6 to exactly one other model: Claude Opus 5.6. For requests to any other model, the Claude API drops those blocks itself. Claude Sonnet 5.5 differs here, since its blocks carry over to several other models.

The router should keep sending the full conversation history after every switch. When the chat later returns to Claude Sonnet 5.6, its earlier thinking blocks are still in the history and the model can read them.